**One text editor tool request, annotated field by field**

The text editor tool is an Anthropic-defined tool that lets Claude view and modify text files. This request supplies it through the Messages API with the Python SDK:

```python
client = anthropic.Anthropic()

response = client.messages.create(
    model="claude-opus-5-6",
    max_tokens=1024,
    tools=[
        {
            "type": "text_editor_20250728",
            "name": "str_replace_based_edit_tool",
            "max_characters": 10000,
        }
    ],
    messages=[
        {
            "role": "user",
            "content": "Can you check my utils/helpers.py file for any performance issues?",
        }
    ],
)
```

**`model`.** Claude Opus 5.6 is one choice among many, since the tool is available on every model. The model also sets the price: the request is billed at that model's standard input and output token rates, as with other Claude tools, and the tool needs additional input tokens beyond the base tokens.

**`type`.** This field picks the tool version. `text_editor_20250728` is the newest entry in the change log. Released on July 28, 2025, it fixed some issues and added one optional parameter, and was otherwise identical to `text_editor_20250429`.

**`name`.** The value `str_replace_based_edit_tool` refers to the `str_replace` command, which replaces an exactly matching piece of text. The tool's name was updated on April 29, 2025, in `text_editor_20250429`, to reflect its `str_replace`-based architecture.

**`max_characters`.** This is the optional parameter from the July 2025 release. It controls truncation when large files are viewed, and works only with `text_editor_20250728` and later versions.

**`client.messages.create`.** The call goes to the Messages API. Besides the Claude API, the tool is offered through the Messages API on Amazon Bedrock, Amazon Bedrock (bedrock-runtime), Claude Platform on AWS, Claude Models on Google Cloud (Anthropic managed and Google managed) and Microsoft Foundry.